The flags `-config`, `-agent` and `-url` tell `./cma-server check-gateway` what to test. That command, part of self-hosted Claude Managed Agents, sends agent identity tokens (signed JWTs naming an agent) to an MCP gateway. `-config` points at a settings file made for the command itself, `-agent` takes the ID of an agent that the gateway allows, and `-url` takes the URL under test. If the signing key belongs to root, run the command with `sudo`.

```bash
./cma-server check-gateway -config check-gateway.yaml -agent agent_011CYm1BLqPXpQRk5khsSXrs \
  -url https://mcp-gateway.example.com/tickets
```